# Worked example: keeping a Claude Code run under a budget

A developer asks Claude Code to complete a task, and the result is correct. The run, however, used far more tokens than the task was worth, and the project has a budget to stay under.

**Step 1: classify the problem.** Claude did not misunderstand the task or stop early. When a result is right but took more time, tokens or permission prompts than it deserved, the remedy is to change a default.

**Step 2: see why the default fell short.** Claude Code usually does the right thing from a first plain prompt with no setup. A budget is an exception because it is a constraint that Claude cannot see from the code alone. It sits in the same group as a deploy process known to one person, a file that must never be read, or a check that must pass before work counts as done. These are the cases in which a little setup pays off.

**Step 3: pick the kind of control.** Spending can be influenced in two ways.

- Non-deterministic, meaning Claude decides: the effort level and Claude's own pace.
- Deterministic, meaning the developer configures it: `--max-turns` or `--max-budget-usd`, each used with `-p`, or a spend limit that the developer has set.

**Step 4: match the control to the need.** The effort level still leaves the amount spent to Claude, so it does not act as a cap. This budget is firm, so the developer adds `--max-budget-usd` to the runs started with `-p`. Had the aim been to bound the number of turns, `--max-turns` with `-p` would have been the option.